`cleared_input_tokens` is the statistic that both kinds of entry share in `context_management.applied_edits`, the array where a Claude API response reports context editing (beta header `context-management-2025-06-27`). The other counter depends on the strategy. Thinking block clearing, `clear_thinking_20251015`, supplies `cleared_thinking_turns`, whereas tool result clearing, `clear_tool_uses_20250919`, supplies `cleared_tool_uses`. This sample shows one entry of each kind:

```json
{
  "applied_edits": [
    {
      "type": "clear_thinking_20251015",
      "cleared_thinking_turns": 3,
      "cleared_input_tokens": 15000
    },
    {
      "type": "clear_tool_uses_20250919",
      "cleared_tool_uses": 8,
      "cleared_input_tokens": 50000
    }
  ]
}
```